The champion recruitment DM is a draft direct message in Anthropic's Claude Code communications kit. It is sent after launch to the two or three people who are most active in the `#claude-code` channel and invites them to make their role semi-official. The draft describes the role as low lift: champions mostly keep posting what they already post, and they get first crack at new features and a direct line to the Anthropic team. The sender also offers to share a short playbook if the person accepts.